**Commits and PRs made with Claude Code: measurable through an API?**

Yes. The Claude Code Analytics API, part of Anthropic's Admin API, supports developer productivity analysis with these measures:

- Claude Code sessions
- lines of code added and lines of code removed
- commits created using Claude Code
- pull requests created using Claude Code

The commit and pull request counts refer to those created through Claude Code's own commit and PR functionality. All of the figures are daily aggregates from the `/v1/organizations/usage_report/claude_code` endpoint, for the one day that you pass in `starting_at`. Calling it requires Admin API credentials.